**So I made a vault with the credentials for my MCP server, and now I'm stuck. How does a Managed Agents run actually get hold of it in Java?**

Attach it when you create the session. `SessionCreateParams.builder()` has `addVaultId`, and a Claude Managed Agents session (beta) can attach one or more vaults that hold credentials for the MCP server URLs its agent declares:

```java
var session = client.beta().sessions().create(SessionCreateParams.builder()
    .agent(agent.id())
    .environmentId(environment.id())
    .asyncTools(BetaManagedAgentsSessionAsyncToolsEnabledParams.builder().build())
    .addVaultId(vault.id())
    .build());
```

`vault` is what `client.beta().vaults().create(...)` returned, `agent` is an agent that already exists, and `environment` is the environment the session uses. Nothing about the vault goes on the agent, which declares the MCP server without any authentication.